**Which sessions belong in a preserved-thinking test suite?**

Simple back-and-forth turns leave untouched the code paths that rewrite a conversation, so a suite made only of them misses prefix check failures, where content before a Claude thinking block changed after it was produced. Include real sessions that resume, switch models, compact, alter instructions, or bring in tools late. For a model with preserved thinking such as `claude-sonnet-5-5`, a change in those sessions should stop the build with a 400. On the Claude API, that takes two things on each request: the beta header `thinking-binding-controls-2026-08-01` and `thinking.block_binding.prefix_mismatch_behavior` set to `"error"`.